`slack_workspace_id` identifies the Slack workspace in a request to the Claude Tag Attach Bundle endpoint, which is a beta endpoint of the Claude API. The field is a string that starts with `slws_`, with a minimum length of 8 and a maximum length of 64. It is paired with `type: "slack_workspace"` in the body of `POST /v1/organizations/claude_tag/bundles/{bundle_id}/targets`.